**I'd like my Zoom Meeting SDK signature to expire almost immediately, but Zoom seems to want a two-hour window. Can I have both?**

You can, by backdating the issue time. Zoom requires that `exp - iat` (expiry minus issue time) be at least 2 hours in the Meeting SDK JWT signature. The bot authentication reference in the Zoom plugin, from Anthropic's knowledge-work-plugins repository, recommends generating the token just before joining with these values:

```javascript
const iat = Math.floor(Date.now() / 1000) - 7200;  // 2 hours in past
const exp = Math.floor(Date.now() / 1000) + 10;    // 10 seconds from now
```

With `iat` 7200 seconds in the past and `exp` 10 seconds ahead, the gap satisfies Zoom's 2-hour rule, yet the token lives only about 10 seconds, which is the security benefit. Because it expires so soon, create it right before use.